Cross-checking how accounts are titled means reading all the custodian, portfolio and alts platforms whose tools were found, so the advisor is not asked to choose among them. In Anthropic's Claude for Financial Advisors plugin this read follows a defined route, and a contradiction between two of the platforms is treated as a blocking conflict for that step. The part of the estate-and-tax-brief skill that works this way, unlike its reads that ask which system to trust, is Step 4.